# Decision guide: summaries or exact text from Claude Sonnet 5.5 under `between_tools`

Consider an agent on the Claude API that runs Claude Sonnet 5.5 without up-front thinking:

```text
thinking: {"type": "between_tools"}
```

The agent has to communicate with its user during a long turn of tool calls. The right channel depends on what the user needs to see.

**The user needs a general sense of progress.** Use the notes the model already writes. Between tool calls, Claude Sonnet 5.5 describes its latest finding and its next step. Short remarks are returned as `text` blocks, and notes that exceed a sentence or two are returned as progress-update `thinking` blocks. With `between_tools`, each such block comes with a summary of the note already in it, so the client only has to render it. Leave `display` out of the request, because `type` is the only `thinking` field this mode accepts and any other returns a 400 error.

**The user needs precise wording.** A code snippet, or a question the model needs answered, should reach the user as exact text instead of a summary. Give the model a tool that sends the user a message, and instruct it to reserve the tool for content of that kind. Put the tool in the session's very first request, so that the `tools` list (`Tools` in the C# and Go SDKs) stays the same from then on.

**The turn goes quiet for too long.** The harness that runs the tool loop can send a reminder asking the model to say briefly what it is doing. When Claude Sonnet 5.5 runs at `high` effort and has a messaging tool, such a reminder makes updates more frequent and cuts the longest silences, and task quality shows no measurable change.